A nightly export that fetches many pages of Claude usage data back to back does not have to wait a minute between calls, because a short burst of faster requests is acceptable. A monitor that runs all day is different and should keep to one poll per minute. A frequently refreshing dashboard should read from a cache of earlier results. These are the polling recommendations of the Usage and Cost API, the legacy reporting API supported for Claude Console organizations.